**How mail can still disappear when deleting is off**

Mail can still be removed after an administrator blocks deletion in Claude for Outlook. One route is a folder that a retention policy empties later on, since nothing prevents Claude from filing messages there. Another is a connector other than the Microsoft 365 one, whose mail-deleting tools continue to function. Neither route is covered by adding `mail.delete` to the add-in's `disabled_features` list.